Ending a session and leaving one are separate actions in the Zoom Video SDK for Web, and a single argument tells them apart. Passing `true`, as in `client.leave(true)`, ends the session; calling `client.leave()` with no argument only leaves it. For finding out who is present, the Zoom plugin's singleton hierarchy guide points to `client.getAllUser()` for the participants and to `client.getCurrentUserInfo()` for the current user. Here `client` is the SDK's `VideoClient`.